**"hours basis unconfirmed: measured or backflushed not known"**

That text is the `confidence_reason` attached to labour hours whose origin is still open, alongside a low `actuals_confidence`. Two questions must be settled before `quote-build` is offered the hours as actuals. First, were they measured through clock-in or an MES, or are they posted standards backflushed when the job completed? Second, which system serves as source of record? The wait does not halt discovery or mapping; the confirmation is simply listed as a prerequisite. The rule is part of the `custom-connector` skill in Anthropic's Claude for Manufacturing plugin.